**Q: I assumed that if my handler subscribes to every share it hears about, the Zoom Video SDK for Windows would skip the local user's own share for me. Is that true?**

It isn't; the app has to filter it out. The Windows screen share guide in the Zoom plugin (anthropics/knowledge-work-plugins) says not to subscribe to your own share, and it lists not filtering self as the reason a user can see their own share. Inside `onUserShareStatusChanged`, compare `pUser`, the user that the callback passes in, with the local user returned by `session->getMyself()`, and return early when they match:

```cpp
IZoomVideoSDKUser* myself = session->getMyself();
if (pUser == myself) {
    return;  // Don't subscribe to our own share
}
```

The guide's example obtains `session`, an `IZoomVideoSDKSession*`, from `sdk_->getSessionInfo()`.